An open-source foundation builds a searchable collection of its staff engineers' debugging sessions. The importer stops at its first failure, and tonight it halted on item 12 of 300 with a 503 mentioning `retention overrides` and `for this session`.

This Claude Compliance API error comes from the retrieve or messages endpoint for local sessions, which run on users' machines. A retention or data-handling setting for that session could not be evaluated yet, and the condition can persist for an extended period. The other 288 sessions have no reason to wait.

The importer should:

1. Save the failing session ID to a deferred list and skip it.
2. Export the remaining sessions.
3. Try the deferred ID on a later run, calling `GET /v1/compliance/apps/sessions/local/{session_id}/messages` without `page`.

Starting fresh matters because messages page cursors expire 24 hours after the walk's first page.